**Which rules govern commands run by a background watch**

The `allow` and `deny` patterns written for Bash in Claude Code also control commands that Claude runs as background watches. In auto mode, the classifier gives those commands the review that Bash commands get, and an allow rule naming the watching tool doesn't exempt them, because Claude Code sets such rules aside while the mode is active. That tool is Monitor, and the rules set aside are the allow rules naming `Monitor`.